**Renewing the egress gateway certificate on Kubernetes**

Certificate renewal for the self-hosted Claude Managed Agents egress gateway, the sandboxes' internet proxy, repeats the entire install step that creates the certificate authority and the gateway key. Do it while no session runs. The one change is a suffix, `--dry-run=client -o yaml | kubectl apply -f -`, on each of the four `kubectl create` lines, for example:

```bash
kubectl -n cma create secret tls cma-egress-ca --cert=egress-ca.crt --key=egress-ca.key --dry-run=client -o yaml | kubectl apply -f -
```

The step generates a new authority and gateway key, so the `egress-ca.key` file deleted after installation isn't required.